**Q: So I've got a service account in our Anthropic organization, and I want to see which workspaces it belongs to, put it in another one, and maybe pull it out again later. What does that look like in the Rust SDK?**

All three tasks are covered by `client.beta().organization().service_accounts().workspaces()`, the beta resource in the Anthropic Rust SDK for a service account's workspace memberships. `list(WorkspaceListParams)` sends `GET /v1/organizations/service_accounts/{service_account_id}/workspaces` and returns `Page<BetaServiceAccountWorkspaceMember>`. `add(WorkspaceAddParams)` posts to the same path and returns one `BetaServiceAccountWorkspaceMember`. Removal uses `remove(WorkspaceRemoveParams)`, which sends `DELETE /v1/organizations/service_accounts/{service_account_id}/workspaces/{workspace_id}` and returns `WorkspaceRemoveResponse`.

```rust
// params: WorkspaceListParams -> Page<BetaServiceAccountWorkspaceMember>
client.beta().organization().service_accounts().workspaces().list(params).await
```